Creating an Admin API key in the wrong organization leaves it unable to reach your Claude Desktop Enterprise Admin Console configuration. The key has to come from the organization that holds the Claude Desktop deployment. One made anywhere else gets `404` from `https://api.anthropic.com/v1/organizations/desktop_config`. A sign of this mistake can appear earlier, at key creation: if the `read:desktop_config` and `write:desktop_config` scopes are missing from the choices, check which organization you are in.